Revenue at an online luggage brand dipped in June, and the operations manager wants to know which customers caused it and how the month compares with last June. The developer would happily let an assistant dig through the data, but she dreads a runaway query or one that alters a table.

The merchant agent in Claude for commerce, an open-source reference blueprint, is built to explain how the business is doing. It covers why a metric moved, which segment drove the move, and pace against a comparable period.

It also offers an optional analysis delegate, which runs queries that are read-only and held under a time and size budget. The retail example in github.com/anthropics/commerce-agents shows the analysis delegate working over a SQL view, with fictional data. She would fork that code and adapt it to the luggage brand's analytics.